The streaming helpers in the Anthropic SDKs are one way to rebuild the `input` of a `tool_use` block from a Claude Messages API stream. In the Python and TypeScript SDKs, they also expose the parsed `input` incrementally, while it is still streaming. Without them, code can accumulate the partial JSON strings from the `input_json_delta` deltas and parse the result when the `content_block_stop` event arrives. A library such as Pydantic can handle partial JSON parsing.